The tie-out function of Numbers Game – Square, a Claude marketplace plugin that books clients' Square sales into QuickBooks Online or Xero, is a comparison between two sets of figures. It sets Square's totals against what was booked. Tying out also shows the accounting firm what was held back and gives the reason why. The plugin's tool list includes a tool named `square_tie_out`.